**The rule covers every callback**

Any time a Zoom Windows SDK app waits for a callback, it has to be processing Windows messages, meaning retrieving them from its queue and dispatching them. The requirement is not limited to authentication. The Zoom plugin's Windows message loop guide closes its list with "Any other SDK callback", after giving three examples by name: `onAuthenticationReturn()`, `onMeetingStatusChanged()` and `onRawDataFrameReceived()`.